**Executive and engineering updates compared**

The stakeholder-update skill in Anthropic's Product Management plugin gives Claude separate templates for leadership and for engineers. They differ in layout and in the advice attached to them.

| | Executive update | Engineering update |
|---|---|---|
| Opening | A Green/Yellow/Red status and a one-sentence TL;DR (the most important thing to know) | Shipped work, linked to a pull request (PR) or ticket |
| Work reported | Progress tied to goals or OKRs (objectives and key results) | In-progress items with owner, expected completion and any blockers |
| Problems | Risks with mitigation plans | Blockers noted on in-progress items |
| Decisions | Needed ones, with options, a recommendation and a need-by date | Made ones with rationale and a link to an ADR (architecture decision record) if one exists; needed ones with context, options and recommendation |
| Ending | Next milestones with dates | Priority changes, then Coming up |

On length, the skill states two ceilings for the executive version: its workflow step says under 300 words, and its tips say under 200.

For executives, the skill advises leading with the conclusion, not the journey. They want "we shipped X and it moved Y metric", not a count of standups held or tickets resolved. Requests must be specific, so "Decision on X by Friday" replaces "support needed."

For engineers, the advice is to link to specific tickets, PRs and documents so they can click through. A change in priorities should come with its reason, since the skill holds that engineers are more bought in when they understand why. Blockers, and what is being done to clear them, should be stated explicitly, and information that does not affect the engineers' work should be dropped.